**Unchosen display behavior and new constraints on a request**

After enabling Claude's thinking in a Claude API request, a developer may notice two things that were never set explicitly. Thinking has a default display behavior, and the request is now subject to limits that accompany the feature. Neither is accidental. Both fall under thinking configuration on Claude Platform, the topic that also covers the `thinking` field and what each model does with each of its values.